Sometimes a Claude API response is needed as plain data, for example to save it to a file or hand it to code that expects a dictionary. The Anthropic Python SDK returns each message as a Pydantic model with conversion helpers built in. For a dictionary, call `message.to_dict()`. When a string of JSON is what you need, `message.to_json()` is the method to use.

```python
from anthropic import Anthropic

client = Anthropic()

message = client.messages.create(
    max_tokens=1024,
    messages=[{"role": "user", "content": "Hello, Claude"}],
    model="claude-opus-5-6",
)

print(message.to_dict())  # dictionary
print(message.to_json())  # JSON string
```